**Do session-level model overrides pick up an agent's new model?**

*Our backend overrides the model whenever it creates a Claude Managed Agents session. I've just migrated the agent definition to a newer model. Is the backend code fine as it is?*

No, it needs an edit as well. In Claude Managed Agents (beta), a session override is a model that your code supplies at session creation in place of the agent's own. Changing the agent definition leaves that code naming the old model.

Set the new model in the override, along with its settings, such as the effort level or inference geo pin you chose for the migration. Do this before the old model's retirement date, because a request that sets a retired model in a session override returns a 400 error.